Four environment variables supply the settings for receiving Zoom events over a WebSocket in the Zoom plugin's Node.js sample. The client credentials come from `ZOOM_CLIENT_ID` and `ZOOM_CLIENT_SECRET`, the account from `ZOOM_ACCOUNT_ID`, and the event subscription from `ZOOM_WEBSOCKET_SUBSCRIPTION_ID`. HTTP calls are made with the `axios` package, while the `ws` package opens the socket.

```javascript
const subscriptionId = process.env.ZOOM_WEBSOCKET_SUBSCRIPTION_ID;
```

That sample is the Pattern 2 (REST API + WebSockets) implementation in the guide titled "Retrieve Meeting Details and Subscribe to Events".